**Q: Anthropic's Digital Marketing team: 5x more site traffic, right?**

No, the 5x figure describes team productivity. In its January 26, 2026 article on how its marketers build with Claude, Anthropic reported that its Digital Marketing team built web development workflows that increased team productivity by 5x year-over-year. The number is Anthropic's own account of its team. It was listed with results from the company's Influencer Marketing, Customer Marketing, Product Marketing and Partner Marketing teams, as evidence that groups across the marketing organization were finding results similar to those of growth marketer Austin Lau with Claude Code.